# Idempotent Versus Atomic Slash Commands

Two reliability patterns for marketplace slash commands appear in `marketplace-considerations.md`, a reference file of the plugin-dev plugin's command-development skill in the anthropics/claude-plugins-official repository. They guard against different problems.

| | Idempotent pattern | Atomic pattern |
|---|---|---|
| Goal | Repeated execution is safe | The operation fully succeeds or fully fails |
| Mechanism | The flag file `.claude/operation-completed.flag` | A temporary workspace from `mktemp -d` |
| Test | Whether the flag file exists | Whether `$?` equals 0 after the changes |
| Running again | Remove the flag, then rerun | After a rollback nothing was applied, so a retry is safe |

With the idempotent pattern, the command first looks for the flag. When the file is present, it prints the completion time stored inside, tells the user to run `rm .claude/operation-completed.flag` and invoke the command again if a repeat is wanted, and exits. When the file is absent, it does the work and records the time:

```bash
echo "$(date)" > .claude/operation-completed.flag
```

The atomic pattern isolates the changes instead. It creates the workspace, makes the changes there, and then either applies them or discards them:

```bash
TEMP_DIR=$(mktemp -d)
```

On success it runs `mv $TEMP_DIR/* ./target/`, and on failure it runs `rm -rf $TEMP_DIR`.

Both templates print status messages along the way. The same reference counts confirmation of successful operations among the details of professional polish, together with progress indicators, estimated time remaining, consistent emoji and symbols, neatly aligned columns, thousands separators in numbers, and appropriate color and formatting.